To train examiners and keep intra- and inter-examiner agreement at an acceptable level, a trial may run calibration exercises both before the study begins and while it is under way. Where these apply, a site's standard operating procedures for quality management should describe them, along with the methods used to train staff and the way that training is tracked. This guidance comes from the NIH/FDA protocol template for Phase 2 and 3 trials in the clinical-trial-protocol skill of the anthropics/healthcare repository.